**How the Google Cloud URL for Create a Memory is put together**

*I swapped the hostname to claude.googleapis.com and kept `/v1/memory_stores/.../memories` right after it. That should be all the change needed, shouldn't it?*

The hostname is only part of it. On Google Cloud (Anthropic managed), the Claude API path for the beta Create a Memory endpoint sits behind a prefix, so the URL path has two pieces joined in this order:

```
/v1/projects/{project}/locations/global/workspaces/{workspace_id}/invoke
/v1/memory_stores/{memory_store_id}/memories
```

The first line names the Google Cloud project, the location and the workspace, and ends in `/invoke`. The second line is the unchanged API path. As a result `/v1` appears twice in the finished URL, which is correct. Anthropic's example request uses `global` as the location.